**What a hand-written Claude Tag API request has to declare**

A cURL call to the beta Claude Tag API (Claude Enterprise only) supplies a key, an API version, and a beta identifier every time, plus a media type whenever it sends a JSON body.

| What is declared | Header | When |
| --- | --- | --- |
| The key | `x-api-key` | Always |
| Version `2026-10-21` | `anthropic-version` | Always |
| `experimental-claude-tag-2026-10-21` | `anthropic-beta` | Always |
| `application/json` | `content-type` | With a JSON body |

The date `2026-10-21` appears both as the version value and at the end of the beta value.